**How to get access as an EFS platform on Google Cloud**

Enterprise Frontier Safeguards (EFS) is a beta feature that keeps retained Claude prompts and responses in a bucket in your own Google Cloud project. Companies that serve Claude models on Google Cloud (Google managed) to their own end customers get access in two stages: link projects, then request approval.

**Before linking.** Confirm which Anthropic organization the Verification Portal has you signed in to, because unlinking is not something you can do yourself. Avoid any project that already handles production traffic, since its requests can be refused while setup is under way. If a different Anthropic organization of yours uses the project, check with your account team first.

**Link each project.** Buckets and the encryption key may sit in the project that calls Claude or in a separate one, and every project involved needs these steps:

1. Go to portal.anthropic.com, open **Linked accounts**, and click **Link account**.
2. Choose **Google Cloud** and type the project ID.
3. Run the gcloud commands displayed, then click **I've granted access**.
4. Pick **Customer use** and click **Verify**.

**Request approval.** Send your Anthropic account team the organization's name, whether you will use your own encryption key, and the number of every project that will call Claude with EFS:

```bash
gcloud projects describe PROJECT_ID --format='value(projectNumber)'
```

Accept the EFS terms for customer use when the team asks.

**Unpack the module.** After approval, the account team sends a Terraform module for your buckets:

```bash
mkdir module && tar -xf download.tar -C module
```

Check the extracted files by following `module/cms-setup/README.md`.